One search can serve many turns in the Claude API, because `tool_reference` blocks, the pointers to discovered tools, are expanded throughout the conversation history. Claude can then call an already discovered tool with no new search. Each later request resends an identical `tools` array, containing the tool search tool and all deferred definitions. It also passes the assistant's earlier content back without edits, including the two blocks that record the search: `server_tool_use` and `tool_search_tool_result`.